The per-day snapshot is what the Claude Enterprise Analytics API returns from each engagement and adoption endpoint: user activity, summaries, projects, skills, and connectors. You specify a date, and the response describes that date. A snapshot is typically ready by about 13:00–13:30 UTC on the following day, which is a 1-day lag. Before it arrives, the most recent day you can retrieve is usually 2 days before the current UTC date. These times are typical rather than guaranteed.